A Java service running on EC2 can pick up its region for Claude Platform on AWS from instance metadata, and a developer's machine can supply it through the AWS config file. Both are checked by the default AWS Region provider chain. The Java SDK's beta client does not consult the environment for a region automatically, though. It does so only when you call the method that uses that chain, `AwsBackend.fromEnv()`.